Twelve class descriptions are missing from a yoga studio network's new timetable after Claude's bulk run. The developer's log says "no text" for all twelve, which explains neither the cause nor the next step.

The Message Batches API reports these cases separately, and the Java SDK exposes them on `response.result()` of each `MessageBatchIndividualResponse`. For a request that errored, the error is reached through two nested calls, `failed.error().error()`. For a request reported as expired, the remedy is to resubmit it.

```java
String id = response.customId();
response.result().errored().ifPresent(failed ->
    System.out.println(id + ": " + failed.error().error()));
response.result().expired().ifPresent(expired ->
    System.out.println(id + ": expired - resubmit"));
```

The doubled `error()` is intentional. With this logging, the developer can read what went wrong for the errored classes and gather the custom IDs of the expired ones to send again.